**Tool search**

Tool search trims tool-definition bloat in the context window when an agent built on Claude has many tools. Its target is the space taken by the definitions of the tools. That sets it apart from tool-result clearing in the Claude API, which drops old tool output, and from programmatic tool calling (PTC), which keeps large results from entering context by running tools inside a model-authored program.